Customize > Connectors is where a person fully disconnects an app from Claude. The steps are to open Customize > Connectors, locate the connected app (a service such as Spotify that was linked to Claude), and disconnect it. The change takes effect right away, and Claude stops accessing the app immediately. This differs from toggling an app off within a chat, which applies to one conversation.